**With IP allowlisting on, can I hand my agent a Claude API key through a vault?**

My thinking is that the allowlist makes the key harmless outside our network.

**Answer:** Don't do it. IP allowlisting (beta) should not be relied on to contain an agent that itself holds a Claude API key or a Claude API access token. Keep both away from the agent, even when they would be stored in a vault.

The allowlist solves a different problem. On the covered Claude Managed Agents (beta) endpoints, it rejects requests from unlisted addresses whether they authenticate with an API key or with an access token from Workload Identity Federation. A key or token that leaks is therefore much harder to use on those endpoints. For Managed Agents, this works only on the first-party Claude API.